**I was made an owner of our organization in Claude for Government, so I figured chatting with Claude came with it. Why can't I send messages?**

Being an owner does not give you a seat by itself. Claude for Government grants administrative access and Claude usage separately. The Owner role lets you manage your organization's users, seats, and settings, while a seat tier is what gives you a usage allowance and access to Claude models.

An owner whose Account tab says "No seat assigned" is in the same position as anyone else without a seat: able to sign in and see the portal, unable to message Claude. The difference is that you can fix it yourself, by going to Admin → Users and assigning yourself a seat.